**I ran `cargo add anthropic`, but some modules of the Rust SDK seem to be missing. Is there a second crate to install?**

What you most likely need is a Cargo feature. The Anthropic Rust SDK, which is in beta and published as the `anthropic` crate, keeps optional functionality behind Cargo features, the named switches that tell Cargo to compile extra parts of a crate. Enable one with this command:

```bash
cargo add anthropic --features <feature>
```

Put the name you want in place of `<feature>`. To get the mock client for tests, for instance:

```bash
cargo add anthropic --features test-util
```

The same command works for the other features, such as `admin` for the Admin API, `schemars` for JSON schemas, or `vertex` for one of the cloud platform clients.